Operations of a few minutes and analyses of several hours call for different answers in the Model Context Protocol (MCP). Amazon's healthcare and life sciences customers wanted concurrent tool calls that can be polled for the shorter work, and push notifications for the longer work so that their agents would not be blocked. The shorter case was supported, while the longer one received just an extensible framework, in the proposal created on 2025-10-20 as SEP-1686.